**A teammate's script uses `claude ultrareview --trust-workspace`, but my older Claude Code install won't take that flag. Is it version dependent?**

It is. Before Claude Code v2.1.309, `claude ultrareview` didn't accept `--trust-workspace`, so the script needs v2.1.309 or later.

On a version that supports it, the flag trusts the current folder for that single run. That helps in scripts and CI jobs, where the subcommand can't ask whether you trust the folder and would otherwise exit with code 1 and `Error: Workspace not trusted`:

```bash
claude ultrareview --trust-workspace
```

Use it only on code you trust, because git and Claude Code can then run programs named in the folder's git configuration and project settings.